The owner of a small shop is handling company paperwork alone, has no lawyer to call and doesn't know where to find one. She says so while setting up Anthropic's corporate-legal plugin.

For non-lawyers without regular attorney access, the plugin's cold-start-interview skill points first to the professional regulator. That is the state bar in the US, the SRA/Bar Standards Board in England & Wales, the Law Society in Scotland, Northern Ireland, Ireland, Canada or Australia, or the local equivalent. The skill says most offer a lawyer referral service as the fastest starting point, and that many offer free or low-cost initial consultations.

For small businesses like hers, it adds that local law school clinics, and equivalents like SCORE mentors in the US, can point her in the right direction. For individuals, it notes that legal aid organizations cover many practice areas.